**Q: New to Claude Code here! I have a dev server running on my Mac, and when Claude tries to hit it on localhost the command can't connect. Sandboxing is on. What do I change?**

On macOS, set `sandbox.network.allowLocalBinding` to `true`. Bash sandboxing runs Claude's shell commands in a sandbox that limits what they can reach, and this setting gives those commands access to localhost.

It isn't limited to your dev server's port: the setting opens every localhost port to sandboxed commands. It's also the macOS fix only, since Linux and WSL2 use a pattern in `sandbox.excludedCommands` instead. If your organization requires Bash sandboxing, save the change in `~/.claude/settings.json`, because Claude Code can then ignore changes in a project's `.claude` settings files.